**`HookEvent`: tool and permission events**

`HookEvent` is the TypeScript Agent SDK type that lists the available hook events as a union of string literals. Six of its members concern tools and permissions: `PreToolUse`, `PostToolUse`, `PostToolUseFailure`, `PostToolBatch`, `PermissionRequest` and `PermissionDenied`. `PostToolBatch` fires once after every tool call in a batch has resolved, before the next model request. The union also covers session, compaction, subagent and configuration events.

```typescript
const toolAndPermissionEvents: HookEvent[] = [
  "PreToolUse",
  "PostToolUse",
  "PostToolUseFailure",
  "PostToolBatch",
  "PermissionRequest",
  "PermissionDenied",
];
```